Two engineers disagree about whether the product lead actually agreed to push a release date during a planning call. One remembers a clear yes, and the other remembers a maybe. The call was recorded in Grain, so the question can be settled from the record. In the Meeting Memory by Grain plugin for Claude, the `what-did-we-say` component answers from the Grain meeting record with cited evidence, according to the plugin's listing. It is intended for questions about what was said or decided and why, whether someone actually said or agreed to something, or what keeps coming up. The engineers' dispute falls under the second kind, and because the answer cites evidence, they can check it against the meeting itself.